`model` is the Claude Agent SDK option, in TypeScript and Python alike, that selects a session's model. Its value is a model alias or a full model name. Use it to pin a specific model, or to pick a smaller one for faster, cheaper agents.

```python
options = ClaudeAgentOptions(
    model="claude-sonnet-5",
)
```

When neither this option, the settings nor the environment selects a model, a new session starts on Claude Code's default model.